**Troubleshooting: Claude's answer is generic or has the wrong tone**

*Symptom.* You asked Claude for an email, a summary, or another piece of writing in the Claude app. The reply could have been written for anyone, or its tone does not suit the reader.

*Explanation.* Generic responses and a mismatched tone are common challenges, and both can be fixed by giving Claude more specific context.

*Step 1: check the prompt for three parts.* An effective prompt for Claude does three things:

- It sets the stage, which means supplying context.
- It defines the task, which is the action you want Claude to take.
- It specifies rules, which cover format and style.

"Write an email about the delay" names an action and nothing else. It leaves out who will read the email, what was delayed, and how the message should sound.

*Step 2: refine in the same conversation.* Claude's first response is a starting point, and iteration is how you improve it. Reply with what was missing: "This goes to a long-standing customer whose order will arrive a week late. Keep it to two short paragraphs and make it warm but direct."

*Step 3: if you keep retyping the same background, use a project.* Projects in Claude are dedicated workspaces with persistent knowledge, custom instructions, and team collaboration. Background material about your customers fits in the project's knowledge, and standing preferences about format and style fit in its custom instructions.